**Preserved thinking: what passes and what may fail with async tools**

Preserved thinking works alongside async tools in the Claude Messages API and applies a prefix check to the conversation. Running results and late results, the results sent for async calls, pass it because they are fresh content appended at the end. Edits are different. Adding the wait tool entry, editing that entry, or editing a result that sits before a response containing a thinking block can each fail the check. What happens after a failure varies by model.